**Q: I set my Claude saved login to "Always allow," so it should never prompt me again, right? It just did.**

"Always allow" lets Claude sign in without asking, but it doesn't rule out prompts. Claude may still ask you to approve a sign-in, for example when:

- your message doesn't name the site
- you're on a new device
- you haven't signed in to Claude recently
- the site spreads its sign-in across multiple pages

There's also a check at setup: to save a login as "Always allow," you confirm your identity by signing in to Claude again. Saved logins are in beta and rolling out gradually on Pro, Max, and Ultra plans in the US.